Hannah writes the documentation for a small open-source note-taking tool, including a page that lists each dependency and the terms it is distributed under. A contributor has just upgraded the project's Anthropic library to Go SDK 2.0.0, and she asks whether that entry is still correct.

It needs an edit. Anthropic's changelog states that, with the new major versions released alongside API version 2026-10-21, the license of the client SDKs and the ant CLI (the command-line tool) moved from MIT to Apache 2.0. Go SDK 2.0.0 is one of those major versions, so Hannah replaces MIT with Apache 2.0 on her page.

The contributor wonders whether sending a different API version would keep the old terms. It would not, because the license change comes with the release itself and holds whichever API version is sent.